`ThinkingConfigEnabled { BudgetTokens = N }` configures budget-based thinking in the Anthropic C# SDK and is intended for older Claude models, those before Opus 4.6 and Sonnet 4.6. `N` must be 1024 or more and must stay below `MaxTokens`:

```csharp
MaxTokens = 4096,
Thinking = new ThinkingConfigEnabled { BudgetTokens = 2048 },
```

Opus 4.6 and Sonnet 4.6 treat the budget as deprecated. It has been removed from Fable / Mythos 5/5.1/5.2, Opus 4.7+ and Sonnet 5+, where sending it produces a 400.